**Q: I learn best from small finished projects. Are there any simple example bots for Zoom Team Chat that I could read through?**

Several appear in the list of official Zoom repositories kept by the partner-built Zoom plugin in Anthropic's knowledge-work-plugins repository. Two of them deal with pictures: `unsplash-chatbot` sends Unsplash photos in Team Chat, and `catbot` is a cat photo bot. `vote-chatbot` is a voting bot for Team Chat. A fourth sample, `zoom-team-chat-shortcut-sample`, is described as a recording management shortcut. All four are in the list's Team Chat & Chatbots group, and Zoom publishes them under github.com/zoom, for example github.com/zoom/vote-chatbot.